**If the configured secret is broken or empty**

An empty HMAC key lets anybody produce a signature that passes, and a secret that isn't valid base64 can bring a request handler down with an exception. A Python AI security server for Inference hooks, a Claude Enterprise-only feature in which Anthropic sends signed requests for verdicts, should fail closed in both situations by treating the request as unverified. That takes two steps: catching `ValueError` during decoding and running `if not key: return False` afterward. The decoding call that needs this protection is:

```python
base64.b64decode(secret.removeprefix("whsec_"), validate=True)
```